**Q: Before wiping the Claude Science desktop app's data, I copied each project's folder to an external drive. Does that include my chats?**

It doesn't. In the Claude Science desktop app, conversations aren't stored in a project's folder. Copying a project's folder from inside the data folder (`~/.claude-science`, or `%USERPROFILE%\.claude-science` on Windows) is a valid way to save files, and so is using **Download** on an artifact, but conversations need separate handling. You can save a conversation individually as a JSON file.

To keep all conversations in the app, leave the data folder in place, along with the folder shown under **Settings > Storage > Data location**. Since the app has closed, also add your work to Claude at claude.ai/move-claude-science before deleting anything.